The later phases of the agent's workflow in riv2025-long-horizon-coding-agent-demo, an archived Anthropic repository, begin with a wait. Once Phase 2a has pushed the CDK stack and stub handlers, the agent polls `deploy-state`, an AWS SSM parameter, until it shows `status=succeeded`. Phase 2b reads `ApiUrl` from that parameter and implements the full Lambda handlers. Phase 3 creates `frontend/.env` containing `VITE_API_URL` and builds the full frontend. Phase 4 writes and verifies tests, using Playwright for the frontend and `backend-verify.cjs` for the backend.